With Claude Tag read-only mode on, claude.ai refuses a person's attempt to turn Claude on in a channel where the pipeline turned it off. With the mode off, the same attempt succeeds, and Claude stays on until the pipeline sets that value again. The pipeline here is the scripts or Terraform configuration that call the Claude Tag API, a beta for Claude Enterprise organizations only.